**SDK tracing: the spans it adds to a Managed Agents trace**

SDK tracing makes the Anthropic SDK in your application emit two kinds of OpenTelemetry spans for a Claude Managed Agents session: the `anthropic.custom_tool_use` span, and a `CLIENT` span for each Sessions API request. Without SDK tracing set up, neither appears. Each client span's child `SERVER` span has the same name and comes from the Claude API. The client spans can be children of your own span:

```text
POST /chat                            (your code)
  anthropic.sessions.events.send      CLIENT (SDK)
    anthropic.sessions.events.send    SERVER (API)
```